# Anatomy of a local session message

The Compliance API, available for session transcripts to Claude Enterprise organizations, rebuilds conversations that ran on users' machines (local sessions) from captured Claude API calls. Its messages endpoint returns records like this one:

```json
{
  "type": "compliance_local_session_message",
  "id": "clsm_01J4KpLmNoPqRsTuVwXyZaBd",
  "role": "assistant",
  "model": "claude-opus-5-6",
  "created_at": "2026-07-09T14:02:11Z",
  "provenance": null,
  "content": [
    {"type": "text", "text": "I'll read the test file first.", "truncated": false},
    {"type": "tool_use", "id": "toolu_01AbCdEfGhIjKlMnOpQrSt", "name": "Read",
     "input": "{\"file_path\":\"tests/auth_test.py\"}", "truncated": false}
  ]
}
```

The `role` is either `user` or `assistant`. Three block types fill `content`. A `text` block has `text` and `truncated`. A `tool_use` block has `id`, `name`, `input` and `truncated`, and its `input` arrives as a string of encoded JSON, as the escaped quotes show. A `tool_result` block has `tool_use_id`, `name`, `is_error`, `truncated` and its own `content` array of `text` entries. Calls and results of MCP tools, and of most server tools, are converted to these two tool shapes. A block of any other type becomes a placeholder reading `[<block type> content not shown]`.

The `provenance` field describes how the content was captured. Its usual value, `null`, means verified content captured by the Claude API. An object signals an exception, with a `type` of `content_unavailable`, `client_asserted` or `synthetic_marker`. Such a record is present but unavailable or unverified, and a reader should accept types and reasons it does not recognize.

In the example, `model` reports that `claude-opus-5-6` served the turn. User messages have a `null` model, and so does every assistant message with a non-null `provenance`.

The timestamp belongs to the inference call, so all messages rebuilt from one call have the same `created_at`. Keep the order in which the endpoint delivers them, because timestamps cannot break those ties. The `id` stays the same for as long as the turn is retained.